On Team and Enterprise plans, and through Amazon Bedrock, Google Cloud, or Microsoft Foundry, admins can run an endpoint detection and response (EDR) sensor in the virtual machine that Claude Cowork uses for code. The sessions covered are local Cowork sessions in Claude Desktop, on macOS and Windows. Those terms are the scope of the Claude Cowork EDR sensor beta that Anthropic announced on November 2, 2026.